**Q: Resending the whole chat history to the Claude API on every turn is getting tedious. Can the server just remember the conversation?**

Yes, through the beta `thread` parameter, which uses server-held conversation state called a Thread. Start by asking the server to hold the conversation's state under the response's `id`:

```json
{"thread": {"type": "create"}}
```

On a later request, resume from a previous response and send only the new turn's messages:

```json
{"thread": {"type": "continue", "previous_message_id": "<id of the earlier response>"}}
```

The response shape is unchanged. `thread` is optional and is also among the fields in a beta Message Batch request's `params`.